Writing tests before starting work, and tracking them in a structured format such as `tests.json`, gives Claude a better long-term ability to iterate on tasks that span multiple context windows. The tests need protecting, so the prompt should remind Claude of their importance:

```text
It is unacceptable to remove or edit tests because this could lead to missing or buggy functionality.
```

A line in Claude's freeform progress notes, such as a `progress.txt` file, can restate the warning against removing tests.